**Q: I've uploaded a PDF with Claude's Files API. How do I actually ask the model about it from Python?**

Add a `document` content block whose source is the file ID, next to a `text` block holding your question, in the same user message. The same shape works for text documents. With Anthropic Python SDK 0.124.0 or later, no beta header is needed:

```python
import anthropic
from pathlib import Path

client = anthropic.Anthropic()
uploaded = client.files.upload(file=Path("report.pdf"))

response = client.messages.create(
    model="claude-opus-5-6",
    max_tokens=16000,
    messages=[{
        "role": "user",
        "content": [
            {"type": "text", "text": "Summarize the key findings in this report."},
            {"type": "document", "source": {"type": "file", "file_id": uploaded.id}},
        ],
    }],
)
for block in response.content:
    if block.type == "text":
        print(block.text)
```

The block's type is `document`, while its source type is `file`.